A board game publisher keeps its rulebooks as .md files and its card lists as .csv files, and a developer wants a rules bot to read them. Both formats are already plain text, so Claude can receive them in either of two ways. The first is to read the file and include its content directly in the Messages API message. The second is to upload it through the Claude Files API, which stores a file for reuse, with an explicit `text/plain` content type. In the Python SDK:

```python
client = anthropic.Anthropic()
uploaded = client.files.upload(
    file=("rules.md", open("rules.md", "rb"), "text/plain"),
)
```

The third tuple element sets the content type. The developer then passes `uploaded.id` as `file_id` in a `document` content block, the block used for plain text. Uploading suits a rulebook that many requests consult, since the content isn't resent each time.